Scenario coverage, API contract coverage and TrueCoverage, a signal drawn from real user behaviour, are among the coverage signals that Claude can read from a user's TestChimp project. Reading them is part of what the Claude marketplace listing calls "a full QA workflow for your repo", meaning quality assurance work on a repository. The connection to the project that supplies these signals is made by TestChimp MCP.